A bookkeeper who manages the sales system for a small landscaping firm is about to let an assistant update customer records, and she wants to know how much of the company's data it might change. In Anthropic's small-business plugin (GitHub repository anthropics/knowledge-work-plugins), the `crm-autopilot` skill answers this with a reference file, `salesforce-fields.md`. That file names the Salesforce objects and fields the skill reads and writes. Anything in the org that it does not list is out of scope and left alone.

The names in the file have two origins: Salesforce's standard-object API names, and the tool contract Salesforce published for Headless 360, the server through which the skill reaches Salesforce. If that server's `discover` tool returns an operation name that disagrees with the file, the name from `discover` is the truth.